`asset.id` is the identifier Canva returns for an uploaded image, and the canva-creator skill in Anthropic's small-business plugin says it is the only value that works in an autofill image field. The skill obtains it by uploading each missing photo and then polling the upload job until `status == "success"`:

```
POST /v1/asset-uploads
GET /v1/asset-uploads/{job_id}
```

Claude then records `asset.id` from the response. The skill warns that an empty string, a URL, a file path or a stale ID fails silently, rendering Canva's stock landscape graphic where the photo should be.